Priya runs a scheduling web app where each customer connects their own Zoom account, and she wants every route handler to receive a working credential without checking expiry itself. The token-lifecycle guide in the OAuth skill of the partner-built Zoom plugin (in anthropics/knowledge-work-plugins) recommends an auto-refresh middleware for User OAuth and Device Flow. The middleware loads the user's `access_token`, `refresh_token` and `token_expiry` from the database, refreshes when less than 5 minutes (300000 ms) remain, and attaches the token to the request before passing control on:

```javascript
let { access_token, refresh_token, token_expiry } = await getUserTokens(userId);
const now = Date.now();
const expiresIn = token_expiry - now;

if (expiresIn < 300000) {
  // refresh, save both new tokens, then replace access_token
}

req.zoomToken = access_token;
next();
```

Her handlers then read `req.zoomToken` and call the Zoom API.